An additional workspace for Enterprise Frontier Safeguards (EFS) sits alongside what an organization already has on Claude Platform without modifying it. Existing workspaces remain as they are, and so do their Developer API keys. This matters because EFS, a beta Zero Data Retention offering for eligible organizations, applies to a whole workspace, so using it for only some traffic calls for separate workspaces. Requests reach the added workspace according to the Developer API key or workspace ID they send.